Invoiced billing, where Anthropic invoices your organization, changes how a Sign in with Claude OAuth app is published. Sign in with Claude is the beta feature that lets people use a Claude account to sign in to your product. With invoiced billing, the app is live the moment you publish it in the Claude Console, and changes that you make afterward need no review.